The owner of a small plant nursery copies order rows out of his shop software, pastes them into Claude, then retypes the corrections by hand. He would like Claude to make the fixes itself.

A custom connector to a remote MCP (Model Context Protocol) server does that by giving Claude tools it can invoke during a conversation. The server's developer defines what those tools do. They can read data from connected applications, create, modify or delete data there, and take actions on the user's behalf. Custom connectors are available on Free, Pro, Max, Ultra, Team and Enterprise plans, with Free limited to one.

Claude can only access resources he has given the server permission to access. He should still stay aware of each action Claude takes and make sure none has destructive or unintended effects, such as deleting an order he meant to edit.